The AskUserQuestion HTML previews demo for the Claude Agent SDK (TypeScript) has two prerequisites: Node.js 18+ and a way to authenticate. Authentication can be either an Anthropic API key or an existing `claude login` session. The second option works because the SDK runs the Claude CLI, so the OAuth credentials that the CLI has stored are picked up automatically.